**Style guide: writing tool definitions that tool search can find**

The tool search tool on Claude Platform lets Claude look through a catalog of tool definitions and load only those that a request needs. It applies the just-in-time retrieval principle of context engineering to tools: a definition enters the context window when it becomes relevant and not earlier. A tool held back this way has to be discovered before it can be called, so authors should know which text is searched.

*Four fields are searchable.* The catalog covers a tool's name, its description, the names of its arguments and the descriptions of those arguments. A tool named `lookup_record` can therefore match on the word "invoice" if that word appears in its description or in an argument called `invoice_id`. Treat all four fields as text that a search may hit.

*Two kinds of query are possible.* Which one Claude uses depends on the variant in the request, and both variants run on Claude 4.5 and later models:

- With `tool_search_tool_regex_20251119`, Claude constructs regex patterns. These are Python `re.search()` patterns, matched without regard to case, so `"get_.*_data"` matches both `get_user_data` and `get_weather_data`.
- With `tool_search_tool_bm25_20251119`, Claude writes a query in natural language.

*Results are few by default.* The API carries out the search and answers with `tool_reference` blocks, one kind of pointer to a matching tool, which it then expands into complete definitions with no work from the application. A search returns no more than 5 of them unless Claude sets a `limit` in its search input. In a catalog where dozens of tools share a word, one default search for that word cannot return them all.